Twelve advanced workflows for Google Analytics 4, spanning reporting, metrics, acquisition, key events, attribution and data quality, are what one Claude marketplace plugin says it provides. That count of 12 comes from the plugin's own listing. The plugin is GA4 Skills by Automations.app, an independent set of read-only skills.